**Reading what is absent from a Claude Managed Agents tool-use event**

Missing fields carry information in Claude Managed Agents, provided you know what a complete event holds. Two fields describe the permission check on a tool call. `evaluated_permission` gives the outcome as `"allow"`, `"ask"` or `"deny"`. `evaluation`, found on most events, is an object whose `type` identifies the policy that led to the outcome. The events that report a permission outcome are `agent.tool_use`, `agent.mcp_tool_use` and `agent.custom_tool_use`, and they report it no matter which policy applies.

| What is missing | What is present | Interpretation |
|---|---|---|
| `evaluation` | `"deny"` | The agent called a tool that is not enabled in the session. The server refused it and evaluated no policy. |
| `evaluation` | `"allow"` | The event predates the field. Treat the policy as `always_allow`. |
| `evaluation` | `"ask"` | The event predates the field. Treat the policy as `always_ask`. |
| `evaluated_permission` | type `agent.custom_tool_use` | Expected on some custom tool events. |

The first row differs in kind from the next two. For a tool that is not enabled, no policy exists to name, because the server denied the call without looking at one. Filling in `auto` or any other policy for such an event would record a decision that never took place. For the older events, a policy did apply, and the outcome is enough to recover it.

As an illustration, take three stored events with no `evaluation`: a `read` marked `"allow"`, a `bash` marked `"ask"`, and a `grep` marked `"deny"`. The first is read as `always_allow` and the second as `always_ask`. The third indicates that `grep` was not enabled in that session.